**Q: We run a large number of Claude Managed Agents. Should I go through and pin every one to a region?**

For a fleet, start at the workspace level. Set `default_inference_geo` in the workspace's `data_residency` block on the Admin API, so that unpinned agents inherit the right geography for their model requests.

Reserve the per-agent `inference_geo` pin (in the `model` config, beta header `managed-agents-2026-04-01`) for agents whose residency must never depend on that default. Unpinned agents resolve the default each time a request is served, so changing it also affects their running sessions. A pin is fixed on the agent and enforced on every turn, which makes it the right control when the guarantee has to survive changes made after the agent ships.